"Edit to `tools`" covers more than removal when the Claude API's advisor tool (beta) is involved. Dropping the tool, through which an executor model consults an advisor model, counts as an edit. So does changing its `model`, `max_uses`, `max_tokens` or `caching` partway through a conversation. Any such edit invalidates the thinking blocks already in the history. If the executor model runs the prefix check, the request can then get a 400 error.